**Q: Filling in a config file. What are the exact model strings for Claude Fable 5.2 and Claude Mythos 5.2, and do I need approval for either?**

A: The Claude API IDs are:

```text
claude-fable-5-2
claude-mythos-5-2
```

The first is Claude Fable 5.2, which all customers on the Claude API can use. The second is Claude Mythos 5.2, available to organizations verified through Anthropic's verification programs, such as the Cyber Verification Program. Their capabilities are the same, so an organization without that verification gives up no capability by configuring `claude-fable-5-2`. The "all customers" statement applies to the Claude API specifically, so check availability separately if you reach Claude through another platform.